A report on a Claude API chat assistant might open by saying that the eval uses single-turn questions while production conversations run for many turns. That early statement lets readers decide how much of the score carries over to real use. Obvious differences between the test cases and actual traffic deserve the same upfront mention. This practice belongs to the "realistic distribution and interaction shape" check in Claude Platform's eval health checklist.